Someone who wants to record gym sessions on a mobile device, noting exercises, sets, reps and weights, can do so with a workout-tracking app that also supports building routines and following progress over time. The mobile app offering these three functions of logging, routine building and progress tracking is called Hevy, and it is listed in the Claude marketplace.